**Can the 3 and 20 block limits in auto mode be adjusted?**

Anyone hoping to raise or lower the number of blocks that Claude Code tolerates before it pauses auto mode has no way to do so. The values stay at 3 consecutive blocks and 20 overall blocks by the classifier model that reviews Claude's actions. The overall tally doesn't climb indefinitely, because it is reset at the moment Claude Code requests your approval on reaching 20. Together, these unchangeable values are called the repeated-block thresholds.